An operations lead at a cleaning company needs the list of status values her Salesforce leads can take, so the unqualified ones can be left out. She looks for a tool named after the lead object and finds none.

In Anthropic's Small Business plugin, Salesforce's standard objects and fields are never tools of their own. According to `crm-of-record.md`, they are reached through Headless 360's four tools: `discover`, `describe`, `dispatch_readonly` and `dispatch`.

One detail can mislead: `describe` describes operations, not objects, so pointing it at the lead object will not yield the picklist, which is the set of allowed values for `Status`. The route takes three steps. The skill uses `discover` to find an object-describe operation, uses `describe` on that operation, and then runs it with `dispatch_readonly`. The picklist that comes back shows which of the org's values count as unqualified and should be excluded.